When a consultant joins an engagement, Arjun's firm gives them access to the client's planning board in Zoom, and takes it back when they roll off. Arjun is automating this and hopes to use the plain, unsuffixed permissions he used for reading boards.

For Zoom Whiteboard collaborators, the people a whiteboard is shared with, no such plain form is listed. The granular OAuth scopes reference in the Zoom plugin for Claude, from Anthropic's knowledge-work-plugins repository, gives only `:admin` scopes (OAuth permission strings) for all four collaborator endpoints. Sharing a whiteboard to new users or team chat channels uses `whiteboard:write:collaborator:admin`. Updating collaborators uses `whiteboard:update:collaborator:admin`, getting a whiteboard's collaborators uses `whiteboard:read:list_collaborators:admin`, and removing a collaborator uses `whiteboard:delete:collaborator:admin`. Arjun's join step therefore relies on the `write` scope and his roll-off step on the `delete` scope.